Once production starts, a sandboxed agent's rules can no longer grow, so spare room between its starting policy and its signed network ceiling gains nothing. For that reason, before leaving staging you cut the ceiling down to what discovery showed the agent needs, keep slack only for what you expect next, and re-sign it. You also commit `policy.yaml`, turn proposals off with `proposals: false`, which is the default, and restart the reviewer service so that it rereads `agentpolicy.yaml`, a file it loads only at startup. The openshell-policy quickstart in anthropics/claude-quickstarts, built on NVIDIA OpenShell, calls this step Freeze.